A ski-rental shop's web app wraps its server-side call to Claude's login service in a `try` block that logs failures and carries on. When the call fails, the customer is still forwarded, with no valid reference in the link.

For a pushed authorization request in Sign in with Claude (beta), where the back end posts login values to `/v1/oauth/par`, the redirect depends on that call succeeding. On an error, the browser is not redirected. In Python with `httpx`:

```python
response.raise_for_status()  # on an error, do not redirect the browser

return {
    "state": state,
    "nonce": nonce,
    "code_verifier": code_verifier,
    "request_uri": response.json()["request_uri"],
}
```

The push runs anew on every click of the sign-in button. The back end stores these four values in that customer's session, and only then answers the click with a 302 to `https://auth.claude.com/oauth/authorize`.